A regional solar installer has approved its first advertising spend. The operations manager, handed the job, wants to reach homeowners who are already looking to buy and is unsure where the money should go.

The Channel Selection Guide in the campaign-plan skill of Anthropic's marketing plugin lists five paid channels:

| Channel | Best for | Effort |
|---|---|---|
| Search ads (SEM) | High-intent lead capture | Medium |
| Social ads | Awareness, retargeting, lead gen | Medium |
| Display/Programmatic | Awareness, retargeting | Low-Medium |
| Sponsored content | Thought leadership, lead gen | Medium |
| Events/Sponsorships | Relationship building, brand | High |

SEM stands for search engine marketing, and lead gen is lead generation. Search ads fit his goal, since the guide matches them to high-intent lead capture. Social ads and display both suit retargeting, display has the lowest effort rating, and events and sponsorships have the highest.